**Q: Can I run the tests for the S3 session store example in the Claude Agent SDK for Python without an AWS account?**

Yes. The reference S3 adapter, `s3_session_store.py`, implements the SDK's `SessionStore` protocol, the interface that conversation transcripts are mirrored through. Its unit tests use `moto`, a library that mocks S3 inside the test process, so no real bucket is involved. From a checkout of the SDK repository, install the optional `[examples]` dependency group and run the test module:

```bash
pip install -e '.[dev,examples]'
pytest tests/test_example_s3_session_store.py -v
```

The tests use `importorskip`, so they are skipped if that group isn't installed. The adapter is reference code to copy into your project. It isn't packaged with the SDK or maintained as production code.